**Session setup failing after 30 minutes on a self-hosted runner**

If a session on a Claude Code self-hosted runner fails during setup after a checkout hook has run for half an hour, the default time limit is a likely cause. Version 2.1.307, released on October 21, 2026, began stopping checkout hooks at 30 minutes. A long-running hook can be accommodated by giving a higher number, or `0`, to the option `--checkout-hook-timeout-min`.